**A pairing session: reading `processing_status` in three places**

Two developers were adding status output to a tool built on Claude's Message Batches API, which handles Messages API requests asynchronously, using the Anthropic Python SDK.

The newer developer began with the overview command and asked how to print the state of every batch. Her colleague typed:

```python
for batch in client.messages.batches.list(limit=20):
    print(batch.id, batch.processing_status)
```

She wondered whether the loop would stop at the end of the first page. He explained that iterating the return value of any `list()` call in the Python SDK walks all pages automatically, so every batch appears. The mistake to avoid, he added, is indexing into `.data` when the complete set is needed, since that attribute covers a single page.

Next came the cancel command:

```python
cancelled = client.messages.batches.cancel(message_batch.id)
print(f"Status: {cancelled.processing_status}")
```

She had expected it to print "canceled". The call is given just the batch ID, he said, and the batch object that comes back shows `"canceling"`. The string `"canceled"` appears elsewhere, as a value of `result.result.type` on individual results.

The last command waited for a batch to finish. She proposed calling `retrieve` once and reading results straight away, and he showed the loop from Anthropic's end-to-end example instead:

```python
while True:
    batch = client.messages.batches.retrieve(batch.id)
    if batch.processing_status == "ended":
        break
    time.sleep(10)
```

The value to wait for is `"ended"`. Any other status leads to a ten-second sleep and another check, and results are read once the loop has been left.